**Once an MCP tool is in my command's `allowed-tools`, do the example commands bother mentioning it again in the instructions?**

They do. In the plugin-dev mcp-integration tool-usage reference for Claude Code, the sample commands give the full name of the MCP (Model Context Protocol) tool twice: in the `allowed-tools` frontmatter and inside the numbered steps of the command body.

```markdown
---
description: Create a new Asana task
allowed-tools: [
  "mcp__plugin_asana_asana__asana_create_task"
]
---

# Create Task Command

To create a task:
1. Gather task details from user
2. Use mcp__plugin_asana_asana__asana_create_task with the details
3. Confirm creation to user
```

The steps collect details from the user, call the tool with them, and then confirm the result back to the user.